**What an HTTP 400 from the Messages API can stand for**

Status 400 on the beta Claude Messages API covers many specific codes, which a client reads from `error.details.error_code`. Three of them concern tools: `tool_reference_unresolved`, `tool_name_conflict` and `available_tools_limit_exceeded`. Four concern threads: `thread_unsupported_request`, `thread_fingerprint_mismatch`, `thread_continue_in_flight` and `thread_already_continued`. Eight concern compaction: `compaction_tool_changes_mismatch`, `compaction_too_many_tool_references`, `compaction_signature_invalid`, `compaction_nothing_to_summarize`, `compaction_incomplete_turn`, `compaction_content_mismatch`, `compaction_block_misplaced` and `compaction_block_ambiguous`. Other 400 codes exist beyond these groups.